**`user.message` and `user.define_outcome` after an interrupt**

These two client events determine which idle counts once a Claude Managed Agents (beta) session with dynamic workflow runs has been interrupted. An idle that the client's own request causes, an interrupt being one example, does not mark the work as done. When a run has ended since the last idle that counted, the client waits for the next idle, and after an interrupt that idle must come later than the client's next `user.message` or `user.define_outcome`. When no run has ended in that span, the idle is handled like any other.